Dev, a build engineer, stores an authentication token as `http.extraHeader` in his `~/.gitconfig`. He locked Claude's shell commands out of his home directory and assumed the token was out of reach too.

It may still be readable. With sandboxing on and `permissions.blockReadsOutsideWorkingDirectories` (v2.1.257 or later) set to `true`, Claude Code deliberately re-opens global git configuration files to sandboxed commands so that `git` keeps his identity and settings. `~/.gitconfig` is one of those files, and so are files it names through `[include]` or `[includeIf]`.

The fix is to add the path of any re-opened file that holds a secret to the `sandbox.filesystem.denyRead` setting. When a `denyRead` entry covers a file, that entry always wins over the re-open. Dev adds the path of `~/.gitconfig` there, and sandboxed commands can no longer read the file.